**Our redirect carries an `iss` parameter. Does Claude check it?**

*Planning split metadata for a Claude Enterprise MCP tunnel. After login, our authorization server appends `iss` to the redirect. Is a close match good enough?*

It has to be exact. Split metadata changes the authorization server's `issuer` to the tunnel hostname of its route, such as `https://auth.abc123.tunnel.anthropic.com`. Any `iss` value (defined in RFC 9207) in the redirect after sign-in must equal that new `issuer`. If it differs, Claude refuses the sign-in. Prepare that change before you edit the metadata documents. For an authorization server that adds its own issuer to the redirect, as Keycloak does, use **Tunnel OAuth configuration** instead: that connector setting holds the URLs and leaves the metadata unchanged.